After a migration to a new model, a Claude-powered app may earn the same grades while writing longer replies, calling tools more often, responding more slowly or costing more per request. A quality score alone would show none of those shifts. The eval runner can capture them case by case, next to quality, as output length (words or tokens), tool-call count, latency and cost. Such measurements are called side-channel metrics.